**Worked example: one request for Workspace members and its response**

An administrator wants to see who is in a particular Workspace and what role each person has. The Claude API offers List Workspace Members for this, a beta organization endpoint reached with `GET /v1/organizations/workspaces/{workspace_id}/members`.

With the Workspace ID in `$WORKSPACE_ID` and the API key in `$ANTHROPIC_API_KEY`, the administrator runs curl and sends the key as a Bearer token:

```bash
curl https://api.anthropic.com/v1/organizations/workspaces/$WORKSPACE_ID/members \
    -H 'anthropic-version: 2026-10-21' \
    -H "Authorization: Bearer $ANTHROPIC_API_KEY"
```

The example 200 response looks like this:

```json
{
  "data": [
    {
      "type": "workspace_member",
      "user_id": "user_01WxYzAbCdEfGhJkMnPqRsTu",
      "workspace_id": "wrkspc_01AbCdEfGhJkLmNpQrStUvWx",
      "workspace_role": "workspace_admin"
    }
  ],
  "first_id": "first_id",
  "has_more": true,
  "last_id": "last_id"
}
```

Start with the outer object, which has four fields. The members are in `data`, an array of `BetaWorkspaceMember` objects. The remaining three, `first_id`, `has_more` and `last_id`, describe pagination, the splitting of results into pages. Here `has_more` is `true`, which tells the administrator that this page is not the whole list.

Next comes the single member inside `data`. Its `type` is `"workspace_member"`. Its `user_id` starts with the prefix `user_`, while its `workspace_id` starts with `wrkspc_`, so the two IDs are easy to tell apart. The role the administrator was looking for is in `workspace_role`, and for this member the value is `"workspace_admin"`.